Changing flows in Zoom Contact Center covers editing a flow, importing one, publishing it and deleting it, along with adding flow entry points and removing them. In the classic OAuth scopes reference that the Zoom plugin for Claude carries in anthropics/knowledge-work-plugins, these six operations share one scope, which is named `contact_center_flow:write:admin`.